A student building a weekend prototype wants the smallest setup that shows a Zoom meeting in a box on the page, and asks which setting cannot be skipped. In Zoom Meeting SDK Web Component View, `client.init()` has exactly one required option: `zoomAppRoot`. Its type is `HTMLElement`, and it is the container in which the meeting UI appears, so the value is the element itself, fetched from the page.

```javascript
const client = ZoomMtgEmbedded.createClient();
const meetingSDKElement = document.getElementById('meetingSDKElement');
await client.init({ zoomAppRoot: meetingSDKElement });
```

Everything else that `init()` accepts, such as `language`, `debug`, `enableHD` or `customize`, falls outside the required group. After initialization, the student still calls `client.join()`, which has required fields of its own.